**Question:** Planning ahead here: our product is built on Claude Managed Agents. If we move it into a workspace with Enterprise Frontier Safeguards, sessions that are already open get grandfathered in, right?

**Answer:** No, open sessions are affected too. A Claude Platform workspace with Enterprise Frontier Safeguards (EFS) turned on refuses some features, and new Claude Managed Agents sessions are among them, so you can't start one there. Sessions that existed in the workspace before EFS was enabled stop accepting new messages.

Managed Agents sessions are one example of what an EFS workspace refuses, not the full list. Check every feature that your product relies on before you turn EFS on for the workspace that serves it.